During an outage, an on-call engineer wants to take the "restart service" ability away from one troubleshooting conversation and rename it "Checkout outage", while every other conversation with the operations assistant stays as it is.

UpdateSession in Claude Managed Agents (beta) handles both:

```
POST /v1/sessions/{session_id}
anthropic-beta: managed-agents-2026-04-01
```

Sending `agent.tools` changes the session's tools, and `agent.mcp_servers` changes its MCP servers. Either is a session-local override: it applies to this session only, which is why this call fits better than UpdateAgent on the saved agent. The condition is that the session must be `idle` for these two fields, so the engineer's tool waits for that state before sending the change.

The new name goes in `title`, and the same endpoint updates `metadata`, where an incident label could go. In Python and TypeScript the method is `client.beta.sessions.update`. In Go it is `Sessions.Update`.